**Privacy settings on a project don't block API tagging**

Marking a claude.ai project as private doesn't put its project tags, labels such as `team` set to `legal`, beyond an automated system's reach. In a Claude Enterprise organization, a system calling the beta Admin API can both see and change the tags on private projects, which goes further than a person's access. Take this into account before building on project tags. The credential with that reach is the Enterprise Admin API key.